**Q: Should I hand-build the S3 bucket and write the access grants for Anthropic myself before our EFS kickoff?**

The Claude Console supplies a setup file for that work. For Enterprise Frontier Safeguards (EFS, in beta) on Claude Platform on AWS, a cloud admin runs this file, and it creates the Amazon S3 bucket, creates a key, and gives Anthropic access. The remaining configuration happens in the Claude Console and belongs to an Organization Admin, who connects the bucket, turns on EFS for each workspace, and attaches any key. Attaching a customer-managed key is optional and permanent, so agree on that before the admin does it. What you can usefully do ahead of kickoff is choose the cloud account and region for the bucket.